**Five misconceptions about Claude API refusals**

A refusal is Claude declining to answer a request. Fallback is retrying that request on another model. Each belief below leads to a bug in code that deals with them.

**"A declined request raises an error."** A refusal is an HTTP 200 response. If it arrives before any output, the `content` array is empty and nothing is thrown. Code should compare `stop_reason` with `refusal` before it touches `content`.

**"A batch with zero errors is a batch with all its answers."** A refused batch request carries the result type `succeeded`. The way to find it is to look at `stop_reason` on each succeeded result, then collect the refused requests and resend them.

**"The next message will clear things up."** A conversation that still contains the declined turn keeps drawing refusals from the model that declined it. Three recoveries work: remove the turn, rephrase it, or continue on the model that answered the retry.

**"Server-side fallback always produces an answer."** Server-side fallback excludes certain refusal categories and never retries them. When a refusal reaches the application anyway, find the cause in the response. A manual retry on another model is appropriate only if the category allows it.

**"Setting up fallback in the main request path covers the application."** Other code paths can send requests with no fallback at all. Retry handlers, background workers, and subagents are the three to inspect when a refusal appears in a system where fallback was supposedly in place.